**Q: No "Accept terms" button on my Programs page. Is there another way in for EFS?**

Yes. The usual route for Enterprise Frontier Safeguards (EFS, in beta on Claude Platform) is for an Organization Admin to open the Programs page in the Claude Console (platform.claude.com/settings/programs) and click **Accept terms** on the **Enterprise Frontier Safeguards** card. When the button isn't there, sign in to the Verification Portal at portal.anthropic.com, select your organization, and click **Accept terms** in the portal.

Look at the Programs page again first, though. If it shows Enterprise Frontier Safeguards with a **Configure** button, your organization already has access. Note that accepting turns on the Compliance API for your organization and for other eligible organizations linked to your portal profile.